Redeploying a stack usually cures drift, so when Anthropic loses access to the Amazon S3 bucket of a hotel concierge bot, the developer's first idea is to run an update. His fallback is a fresh stack beside the broken one.

Neither is right here. The bucket is customer-owned storage for Enterprise Frontier Safeguards (EFS), in beta on Claude Platform, and it was set up with CloudFormation. When something removes Anthropic's access, the IAM roles must be restored exactly as they were, and three actions are off limits for a CloudFormation setup:

- deleting the stack
- updating the stack
- creating a second stack for the same bucket

He should contact his Anthropic account team at once instead. Speed counts, because while Anthropic can't write Sealed Safety Data to the bucket, it retries only for a limited time.